**One saved agent, two roles, two entries**

To let a lead delegate to an existing agent and also let background workflows use it, name that agent twice in the Claude Managed Agents (beta) definition:

```json
{
  "multiagent": {
    "type": "multiagent_20261001",
    "subagents": {
      "type": "enabled",
      "predefined_agents": ["agent_01J8XkN5uT3vHpLqRfWdY2"]
    },
    "workflows": {
      "type": "enabled",
      "predefined_agents": ["agent_01J8XkN5uT3vHpLqRfWdY2"]
    }
  }
}
```

A single mention would grant only one of the roles. The repetition is needed because `subagents.predefined_agents` and `workflows.predefined_agents` are separate lists, though they accept the same entry forms and follow the same rules. Amazon Bedrock doesn't offer this `multiagent` type.